**One of our teams runs a cluster and another has a single VM. Which MCP tunnel deployment suits each?**

Claude Platform offers two production paths for MCP tunnels (research preview), and they line up with your two teams.

For the VM, use **Deploy with Docker Compose**. It is a hardened single-host deployment, and it works with or without programmatic access.

For the cluster, assuming it runs Kubernetes, use **Deploy with Helm**. That path is the Kubernetes deployment and comes with automatic credential management.

Don't confuse the first option with the quickstart stack, which also uses Docker Compose. The quickstart relies on manual credential provisioning and is the shortest path for local testing, so both teams should move to one of these two deployments for production.